Netlify's plugin for Claude, according to its listing in the Claude marketplace, lets users control all aspects of a site on Netlify. The listing gives three examples of that range: creating secrets, enforcing access controls, and aggregating form submissions. In the listing's own words, "You'll be able to control all aspects of your site from creating secrets to enforcing access controls to aggregating your form submissions."